**Verify** is the control next to each key in the **Encryption keys** list of the Claude Console. On Claude Platform it checks a customer-managed encryption key (CMEK), such as an AWS KMS key, after the key has been added and before it is attached to a workspace. A passing check displays **Connected**. A check that doesn't pass displays **Connection failed**.